**Q: I can't find a variant-id field in Claude Commerce Agents. Also, will a search for king size return the king variant?**

There is no separate variant-id field in Anthropic's anthropics/commerce-agents repository. A variant's id goes wherever a product or listing id goes. Families (products with options) and variants (one value per option) share one id namespace, so if a parent's platform id can equal a child's, prefix the family id in your backend.

Search matches option values as well as attributes, so a filter like size = king works. It normally returns families. The exception is a backend that has already resolved every option from the query, which may return the variant itself.